**Looking up past Grafana alert state changes**

To see how alerts changed state over a period, rather than what is active at this moment, a caller asks Grafana for its state-change history. The window is set with `from` and `to` in unix seconds, not milliseconds. Two more parameters are available: `ruleUID`, and `labels_<name>`, where `<name>` is filled in by the caller. According to the endpoint reference of Anthropic's grafana-api skill (claude-tag-plugins), the route for this is `GET /api/v1/rules/history`.